One wrong character in a configuration value can make the Claude API answer with a 404 `not_found_error`. When the endpoint is correct and the request still comes back as not found, check the spelling of the value sent in `model`. A misspelled model ID is a common cause of this status, and another is a model that the organization cannot access. A correctly written ID looks like `claude-opus-5-6`.